**Q: If I put Claude Code plugin commands into subfolders under `commands/`, the folder name shows up in the help label, right?**

Yes. Subdirectories inside a plugin's `commands/` directory create namespaces, and the subdirectory's name becomes the namespace. Claude Code displays it in `/help` as "(plugin:plugin-name:namespace)". The plugin-dev plugin's command-development reference illustrates this with two folders:

```
plugin-name/
└── commands/
    ├── review/
    │   ├── security.md    # /security (plugin:plugin-name:review)
    │   └── style.md       # /style (plugin:plugin-name:review)
    └── deploy/
        ├── staging.md     # /staging (plugin:plugin-name:deploy)
        └── prod.md        # /prod (plugin:plugin-name:deploy)
```

Here `commands/review/security.md` appears as `/security (plugin:plugin-name:review)`. The command name still comes from the file, while the folder name `review` is added to the end of the label.